**Causes and checks for `permission_error`**

`permission_error` is the Claude API type tied to status 403. It means the API key isn't permitted to use the resource the request specified. The check to make is in the Claude Console: review your organization's access and its workspace settings. Claude Code and the Claude Agent SDK add another possible trigger, since continuing a conversation that comes from a different organization can produce a 403 there.